CourtListener, Trellis, Everlaw and Aurora are the legal research connectors of `litigation-legal`, the Litigation Counsel Plugin in Anthropic's claude-for-legal repository. CourtListener covers U.S. court opinions, PACER dockets and citation verification. Trellis is a state trial court dataset of dockets, rulings, verdicts, and judge and opposing counsel analytics. Everlaw reaches the user's eDiscovery projects. Aurora is read-only Consilio ediscovery, with every record cited to source.